**How do I keep the MCP tunnel connect token away from our inspecting proxy?**

*Claude Enterprise MCP tunnel, forward proxy with TLS interception. I'd like the proxy not to see the connect token. What's the option, and what does it cost me?*

Exempt the tunnel client from inspection. The connect token then stays hidden, and the forward proxy's view is limited to the setup component's requests and the setup token that goes with them.

You accept two trade-offs. First, two hostnames need an exemption on the forward proxy. Second, the exempt connections carry no Tenant Restrictions header, so Tenant Restrictions, the network-level access control feature, don't apply to them. The alternative, inspecting all connections, lets the forward proxy read both tokens.